**Briefing for fund partners: how Anthropic decides on VC Partner Program applications**

**Subject.** Anthropic runs the Anthropic VC Partner Program to partner with venture capital (VC) firms that back fast-growing, AI-native startups. Its invitation to apply goes to funds that meet two conditions: they are actively investing in founders who build on AI, and they want to connect their portfolio companies, meaning the startups they have invested in, with Claude.

**Who decides.** Anthropic states that "Eligibility is determined at Anthropic’s sole discretion." The decision on whether a fund qualifies belongs to Anthropic alone.

**What Anthropic looks at.** Several factors enter the evaluation of a VC partner. Anthropic names these three and says that the list is not limited to them:

- It considers the fund's performance and market traction.
- It considers how mature the fund's AI investment strategy is and how wide its scope is.
- It considers how far portfolio companies have already adopted and integrated Claude.

**Rights that Anthropic reserves.** Anthropic keeps the right to modify these criteria. It also keeps the right to reject any application, and it does not have to provide specific reasons for such a determination.

**What follows for an applicant.** A strong showing on the three named factors does not guarantee admission, because the list is open, the criteria can change, and the final call is discretionary. A fund whose application is declined may not be told the specific reasons.